**I'm making a café scene in Seedance with QuickDesign. If I turn the music off, I should spell out the background sounds I still want, like chatter and the espresso machine, so they don't disappear too. Right?**

No, the QuickDesign skill advises against that. It says to write only "No music score. No subtitles or on-screen text." and to leave those lines unexpanded. Lists of ambient sounds to keep, such as street noise, café chatter, dish clatter, an espresso machine or footsteps, are exactly what it tells you to leave out. The skill's reasoning is that Seedance produces natural ambient sound on its own. When you enumerate the sounds, the model treats your list as a script, and the audio comes out feeling staged. The skill's advice is "Trust the model."